Someone on a Free, Pro, or Max plan who opens the list of models in chat, Claude Cowork, or Claude Design may notice that an older Haiku option is missing. The same gap appears in Claude Desktop and Claude Mobile. The missing model is Claude Haiku 4.5, which Anthropic took out of the model selector in those products on October 29, 2026.